**Q: How should `isYounger` look in an MCP App supersession election when some widget copies hold server keys and others hold `Date.now()` fallbacks?**

Track where each key came from and return `false` when the sources differ. `isYounger` is the function that tells a widget copy in Claude whether a sibling is newer than itself. In TypeScript:

```ts
type KeySource = "server" | "client";
let keySource: KeySource = "client";

function isYounger(other: { orderKey: number; seq?: number; instanceId: string; keySource: KeySource }) {
  if ((other.keySource === "server") !== (keySource === "server")) return false;
  if (other.orderKey !== orderKey) return other.orderKey > orderKey!;
  if (other.seq != null && seq != null && other.seq !== seq) return other.seq > seq;
  return String(other.instanceId) > String(instanceId);
}
```

The first check prevents a comparison between a server timestamp and a client timestamp. Keys from the same source are then compared by `orderKey`, with ties broken by `seq` (the server's monotonic counter) and finally by instance ID. Call the function only after your own key is finalized, so that `orderKey` is set.